**Q: I saw something about `MFG_MARGIN_RULES` being JSON. I run quoting, not code. Am I going to have to write JSON to set our margins in Claude for Manufacturing?**

No. The `onboarding` skill says never to ask anyone to write JSON. It tells Claude to ask about margin in plain language: "What margin do you usually quote at, and is there any customer or kind of job where it's different?" From your answer, Claude is to record a default margin plus overrides under `by_customer` and `by_job_type`, arranged in the `MFG_MARGIN_RULES` JSON shape. Your part is to describe the usual margin and its exceptions in ordinary words.